A journalist who is new to covering government technology keeps reading that cloud products have been cleared for use by federal agencies, and he wonders whether there is a common way of assessing their security. There is: the Federal Risk and Authorization Management Program, known as FedRAMP, provides a standardized approach to security assessment for federal cloud services. One example he can cite is Anthropic's announcement of April 2, 2025, that Claude models were authorized for FedRAMP High workloads through Google Cloud's Vertex AI platform. Anthropic said that federal agencies can use Claude on Vertex AI in environments authorized up to FedRAMP High while maintaining compliance requirements for sensitive unclassified data.